Trial supplies have to reach the investigator, be distributed by someone (possibly through a drug repository or pharmacy), and be disposed of when expired or returned when unused. A protocol states those plans, covering delivery of both intervention and control product, though the detail may go into a manual of procedures (MOP) or a separate standard operating procedure (SOP). The place for this is Section 6.2.1, Acquisition and accountability, in the FDA Clinical Protocol Template of the clinical-trial-protocol skill in anthropics/healthcare.